A DevOps engineer at a weather-data company has a build pipeline that trades a token from the company's identity provider for Anthropic API access. The step has started misbehaving, and he can't tell from pipeline output whether the exchange is even being tried.

The Claude Compliance API activity feed logs these attempts as `platform_federated_authentication`. The type covers two cases: a federated workload identity attempting to exchange an OIDC token for Anthropic API credentials, and an OAuth app attempting to authenticate with a token from its identity provider. His pipeline is the first case.

```http
GET /v1/compliance/activities?activity_types[]=platform_federated_authentication
```

The type describes an attempt, so its presence alone doesn't say the exchange succeeded. The request returns activities for the caller's parent organization, or for the organization itself when it has no parent.